Claude Opus 5.6 and Claude Sonnet 5.6 were the subject of an entry in Anthropic's claude.com changelog dated December 21, 2026, titled "Better time estimates in Claude Opus 5.6 and Claude Sonnet 5.6." The entry stated that the two models now gave more realistic estimates of how long their own work would take. It was listed under the Engineering department and the API account type.